**I got "Couldn’t connect to" followed by my server's name in Claude Desktop, and a coworker only sees "Connection failed". Neither matches a specific error we can look up. What now?**

For the error titled `Couldn’t connect to <host>`, check whether its text mentions a host key. If it does, handle it as a changed or untrusted host key. A rebuilt or reinstalled machine presents a new key, but so does something that intercepts the connection, so don't connect if you've connected before and nothing changed on the machine.

If there's no mention of a host key, try the SSH connection in a terminal on your computer. Your coworker should do the same: `Connection failed:` with a short reason, or `Connection failed` alone, also calls for a terminal test.